**What carries `prevent_destroy`**

`prevent_destroy` sits on four parts of the Terraform setup for a customer-owned Amazon S3 bucket used with Claude's Enterprise Frontier Safeguards (EFS, beta): the key, the bucket, the bucket's settings and the bucket policy. Its effect shows when someone runs `terraform destroy` with no `-target`. The command fails, and not a single resource is destroyed.